# Questions and answers: Claude Code npm installs in restricted or unusual environments

**We install everything with `--ignore-scripts`. Does that break Claude Code?**
It leaves the install unfinished. The platform package containing the native binary still downloads, but the postinstall step that puts the binary in place doesn't run. Some pnpm configurations behave the same way. Either reinstall without the flag or run the script by hand, asking first where an organization restricts install scripts. A global install uses `node "$(npm root -g)/@anthropic-ai/claude-code/install.cjs"`. A local one uses `node node_modules/@anthropic-ai/claude-code/install.cjs`, run from the folder you installed to.

**What if postinstall can never run here?**
Launch Claude Code through the wrapper included in the package:

```bash
node node_modules/@anthropic-ai/claude-code/cli-wrapper.cjs
```

It finds the downloaded platform package and starts it. The price is an additional Node process every time Claude Code starts.

**The wrapper printed `Could not find native binary package`. Now what?**
That message means the platform package was never downloaded. The binary is an optional dependency, so fix any setting that disables optional dependencies first, then reinstall.

**Our installs go through a corporate npm mirror. What must it contain?**
It needs the `@anthropic-ai/claude-code` meta package and every one of the eight `@anthropic-ai/claude-code-*` platform packages. When the mirror is missing platform packages, the native binary may not be found after an npm install.

**Can we run Claude Code on FreeBSD?**
No binary is shipped for it, and the Claude Code installer reports the platform as unsupported. Versions before v2.1.205 mistook FreeBSD for Linux and downloaded a binary that couldn't run.